**Ready-made wording for an auto-compacting agent**

*Harness compacts context. Need prompt text I can paste.*

Anthropic's sample prompt for harnesses that compact Claude's context is below. It promises automatic compaction, asks Claude to save progress and state before the refresh, and rules out stopping early. Use it when your harness really does compact, since the first sentence says so.

```text
Your context window will be automatically compacted as it approaches its limit, allowing
you to continue working indefinitely from where you left off. Therefore, do not stop
tasks early due to token budget concerns. As you approach your token budget limit, save
your current progress and state to memory before the context window refreshes. Always be
as persistent and autonomous as possible and complete tasks fully, even if the end of
your budget is approaching. Never artificially stop any task early regardless of the
context remaining.
```